A Claude Builder Club is a campus club for AI builders, set up and led by an undergraduate in collaboration with Anthropic as part of the Claude campus program. The student leading it organizes technical and non-technical workshops that feature Anthropic guest speakers, runs hackathons and demo nights for student builders, and regularly shares updates, tips and resources, such as API credits, with members.